**Client-side doesn't always mean HIPAA eligible**

Two client-side tools on Claude's `/v1/messages` endpoint share eligibility for zero data retention, under both Legacy and Enterprise Frontier Safeguards (beta) arrangements, yet they split on HIPAA readiness. The one whose screenshots and files stay in the developer's environment is eligible: computer use, the `computer` toolset or tool. The other is not covered, and the API accepts requests containing it anyway, so success doesn't prove coverage. That one is browser use, the `browser` toolset.